Hannah enabled screen control for Claude in her Mac terminal, then asked it to rename a batch of files and update a ticket. No window moved and nothing was clicked, so she wonders whether her setup is broken.

This is the intended behavior of Claude Code. Computer use, where Claude operates apps through the screen, is the broadest and slowest of Claude's options, so it tries more precise tools first. An MCP server for the service comes first, if Hannah has one. A task that amounts to a shell command goes to Bash. Browser work goes to Claude in Chrome when that is set up. Only when none of these applies does Claude turn to computer use. Screen control is kept for what nothing else can reach: native apps, simulators such as the iOS Simulator, and tools without an API.